A provisioning script for a multi-tenant bookkeeping product creates one Claude Managed Agents vault credential per customer through the API. The author left out any setting about where the key may be inserted, assuming the default was the tightest option.

For `environment_variable` credentials, where a sandbox placeholder is replaced by the real secret at egress, that setting is `injection_location` inside `auth`. On create through the API it resolves in two ways. Omitting the field entirely enables both header and body substitution. Providing the object makes any field left out of it default to `false`.

So the script's credentials currently allow both locations. To create header-only ones, it adds this to `auth` in the `client.beta.vaults.credentials.create(...)` call:

```json
"injection_location": { "header": true }
```

That resolves to `header: true`, `body: false`. By the same rule, creating with `{"body": true}` alone yields a body-only credential, so a service that needs both takes both fields set to `true` or no object at all.